**A Code-only setup for Claude Desktop on 3P**

When an administrator wants users of Claude Desktop on third-party (3P) to have Code and nothing else, two conditions have to hold. Code, which runs the same Claude Code engine as the standalone CLI, must remain turned on, so `isClaudeCodeForDesktopEnabled` must not be `false`. The configuration must also give the key `desktopHome` the value `off`.